**Q: I'd love to know whether my PD-L1 binder designs might also stick to a related protein. Does the Binder Gauntlet sample give me something to test that against?**

It does, as an optional step. Human PD-L2 (UniProt Q9BQ51) is the closest paralogue of PD-L1, and the sample in Anthropic's life-sciences repository fetches its sequence as `controls/Q9BQ51.fasta`. If you want a selectivity screen, the IgV domain of PD-L2 is the counter-target, the related protein against which you check your PD-L1 designs. This belongs to the gauntlet's specificity check, labelled A6, and to section 13 of the guide. The sample README says to choose the PD-L2 domain boundaries from the UniProt entry's annotation.